**A prompt with more than 100 agent or MCP resource mentions**

If a single Claude Code prompt contains 130 `@`-mentions of MCP resources, the 30 beyond the first 100 still resolve, yet the OpenTelemetry export shows at most 100 records for that type. Agent mentions have a separate ceiling of 100. Both ceilings apply every time Claude Code reads a prompt. They limit the `claude_code.at_mention` event for the `mention_type` values `"mcp_resource"` and `"agent"`, so dashboards built on that event undercount prompts that pass either number.